**We run the MCP tunnel stack for Claude Enterprise on two clusters, deployed with Argo CD. Is adding the authorization server route on one of them enough?**

One isn't enough. The route that carries Claude's OAuth calls to your authorization server has to be set up on each cluster or host that runs the tunnel stack, so repeat the steps on both.

Because you use Argo CD, turn off automated sync while you work through them. The steps are adding the route under `gateway.config.routes` in the chart values, letting the proxy connect to the authorization server, and checking the proxy's server certificate. The final step is applying the change to the running tunnel stack.